**Q: Foundation Models already runs in our shipping app, so any OS that has the framework should handle Claude too, right?**

Having the framework isn't enough. Claude is a server-side language model from the framework's point of view, and Apple's Foundation Models framework supports that kind of model starting with the OS 27 betas. The Claude for Foundation Models Swift package therefore needs one of four operating systems: iOS 27, macOS 27, visionOS 27 or watchOS 27. On the tooling side you need Xcode 27. Every one of those releases is in beta, Xcode included. The package itself is beta as well, and APIs might change during the beta period.